# Threat model entry: screenshots from a remote MCP server

**System.** An application on `claude-opus-5-6` uses the MCP connector, the beta Claude Messages API feature that calls remote Model Context Protocol (MCP) servers without a separate client. One tool takes screenshots of web pages.

**How the exposure begins.** Images such as screenshots and charts reach Claude and the response when the request sends `mcp-client-2026-11-21` as its only MCP beta header, apart from images the API leaves out. Turning on this image beta is the step that opens the path.

**Threat.** Indirect prompt injection, meaning instructions that arrive through content from a tool rather than from the user. A picture can contain written text intended to steer Claude.

**Why output filtering does not cover it.** The order of events works against the application. Claude is given the image first, and application code can examine it only afterward. A check on the response therefore runs after the exposure.

**Control.** Connect only MCP servers that the team trusts. The decision is made when a definition is added to `mcp_servers`, so that is where review belongs.

**Related asset: the access token.** A server that requires OAuth needs an access token, which travels in the server definition:

```json
{
  "type": "url",
  "url": "https://example-server.modelcontextprotocol.io/sse",
  "name": "authenticated-server",
  "authorization_token": "YOUR_ACCESS_TOKEN_HERE"
}
```

| Duty | Owner | When |
| --- | --- | --- |
| Decide whether the server is trusted | Developer | Before connecting it |
| Complete the OAuth flow | Developer | Before the API call |
| Refresh the token | Developer | As needed |